**We're moving a multi-stage data migration to Claude Fable 5.1. Should I script every step of the method in the prompt, or can I just state the goal?**

A clear goal is usually enough. Claude Fable 5.1 can carry very long tasks with little guidance on methodology, and it does this best when it knows exactly what outcome you want. A migration that runs asynchronously, with nobody replying in real time, does call for one addition: a nudge telling the model not to end its turn while work remains. On complex asynchronous workloads without that instruction, Claude Fable 5.1 sometimes hands control back early, either by announcing its next step or by asking permission for something you already requested.